**Keeping a tall MCP widget from being clipped**

Tall renders in an MCP app widget get cut off when the host's iframe stays at a fixed height, a problem for any widget whose height depends on its data. The fix lets the iframe follow the content: a `ResizeObserver` watches the render and sends `ui/notifications/size-changed` to the host. The messaging reference in Anthropic's `build-mcp-app` skill (`mcp-server-dev` plugin) turns this on through the third constructor argument of the `@modelcontextprotocol/ext-apps` `App` class, with the option `autoResize: true`.

```js
new App({ name: "MyWidget", version: "1.0.0" }, {}, { autoResize: true });
```